**I believe sketches made with the algorithmic-art skill can be still images as well as animations. Is that true, and what does the canvas code look like?**

It's true. Anthropic's algorithmic-art skill, in the anthropics/skills repository, uses the standard p5.js structure, and its `draw()` function can be static (using `noLoop`) or animated:

```javascript
function setup() {
  createCanvas(1200, 1200);
  // Initialize your system
}

function draw() {
  // Your generative algorithm
  // Can be static (noLoop) or animated
}
```

The `setup()` function calls `createCanvas(1200, 1200)` and is where the system gets initialized. The `draw()` function holds the generative algorithm itself. The skill gives this as the canvas setup among its technical requirements for the p5.js implementation.